If traces from Office agents arrive at your OpenTelemetry collector with prompts, tool inputs, tool outputs and document URLs, but never show a user identity, MCP metadata or a file upload span, that is expected on Amazon Bedrock, Google Vertex AI and gateway setups. Those setups have no Claude.ai account behind them, so nothing drawn from a Claude.ai user or organization profile can be filled in. The data you do get matches the core payload of Claude.ai Enterprise mode exactly. Anthropic calls this mode a direct provider deployment.